A `self_hosted` environment changes who executes part of `agent_toolset_20260401`, the prebuilt toolset of Claude Managed Agents. The file and bash tools become the job of the developer's own worker, which has to supply them and run them. The choice has no effect on `web_search` and `web_fetch`: Anthropic's servers execute both, exactly as they do for a `cloud` environment. Only the file and shell side of the toolset relocates.